**Which suffixes Zoom Revenue Accelerator scopes offer**

A developer looking for a `:master` scope on the Accounts or Conversations endpoints of Zoom Revenue Accelerator will find none in the Zoom plugin's `granular-scopes.md`. Those endpoints come with a plain scope and an `:admin` variant, apart from "Get a user's playlist", which lacks the `:admin` form. The lines below show "Get indicators settings" (first two) and the playlist endpoint (third), all starting with the product's prefix, `zra:`.

```
zra:read:indicator
zra:read:indicator:admin
zra:read:list_conversation_playlists
```